**Which large-session error is worth retrying**

Of the two errors that a very large local session can trigger on the Claude Enterprise Compliance API messages endpoint, only the 429 should be sent again. A 400 saying the page is too large to read should not be repeated. For the 429, the client waits the number of seconds given in `retry-after` and then resends the request with nothing changed, including any `page` cursor. This response says nothing about the organization going over a rate limit. It is recognized by `error.details.error_code` holding the value `transcript_read_server_busy`.